"Verify changes" names the follow-up step after an edit made with the Claude API's text editor tool (`str_replace_based_edit_tool`), the client-side tool that lets Claude view and modify text files. When Claude has changed a file, confirm the result by running tests or by checking that the code still works as expected. For a Python file, one available check is to parse it with `ast.parse` and look for syntax errors.